**I copied an example with `'claude-opus-4-8'` into my refusal middleware config. Model names are the same everywhere Claude is hosted, so I can leave it, yes?**

Check it against your provider first. The fallback model given to the PHP SDK's `RefusalFallbackMiddleware` has to use the model ID of the provider that the client talks to. Examples usually look like this:

```php
new RefusalFallbackMiddleware([['model' => 'claude-opus-4-8']])
```

If your provider identifies that model differently, put its ID in the `'model'` entry. IDs do vary: Amazon Bedrock adds an `anthropic.` prefix, though on Bedrock's `MantleClient`, as on `Foundry\Client`, you write the retry yourself. The middleware serves providers without server-side fallback support, where it has the SDK retry refused `->beta->messages` calls.